**Our OpenTelemetry collector uses a private CA and wants a client certificate. I set the usual `OTEL_EXPORTER_OTLP_*` certificate variables for Claude Code. Will they work with the collector we entered in the Enterprise Admin Console?**

They won't be used. Claude Code's exports to the collector you set in the console skip `OTEL_EXPORTER_OTLP_CERTIFICATE`, `OTEL_EXPORTER_OTLP_CLIENT_CERTIFICATE`, and `OTEL_EXPORTER_OTLP_CLIENT_KEY`. Switching to gRPC doesn't change that.

Use different variables instead. For a private certificate authority, set `NODE_EXTRA_CA_CERTS`. For a client certificate, set `CLAUDE_CODE_CLIENT_CERT` and `CLAUDE_CODE_CLIENT_KEY`.